An analyst at a ticketing company exported 2,500 visitor addresses after a concert sale and wants them checked in batches. His question is how many can go into one request.

He is using the IPGeolocation.io MCP Server, the official connector from ipgeolocation.io that can be added to Claude from the Claude marketplace. Three of its 16 tools have "bulk" in their names:

```
bulk_lookup_ip
bulk_security_check
bulk_parse_user_agent
```

Bulk operations use a default cap of 1,000 items per request in this MCP server. Under that default, his 2,500 addresses do not fit in one call to `bulk_lookup_ip` or `bulk_security_check`. He needs three requests, for example 1,000, 1,000 and 500. The same default applies if he later sends browser identification strings to `bulk_parse_user_agent`. The figure is a default, and it describes this MCP server specifically.